Before claude-opus-5-6 can give its complete explanation of what it found in a file and what it changed, the requested edit has to happen, and the developer's application is what makes it. The application pulls three values out of the tool use request (`path`, `old_str` and `new_str`), replaces the old text with the new text in that file, and reports the results back. This is the handling of the `str_replace` command in the Claude API text editor tool.